`files-api-2025-04-14` identifies the beta period of the Claude Files API: it is the header value that older file-handling code attached to its requests. The Files API has since left beta, so current TypeScript code on SDK 0.119.0 or later omits the header and calls `client.files` directly.

```typescript
import Anthropic from "@anthropic-ai/sdk";

const client = new Anthropic();
await client.files.delete("file_011CNha8iCJcU1wXNR6q4V8w");
```

The header still affects responses. Requests that send it get the `expires_at` field back only when the file has an expiry.